A crossword app's developer watches his eval dashboard for suspicious spikes, assuming that a faulty grader would announce itself with one. No spike comes. Meanwhile the Claude-powered hint writer keeps failing on anagram clues, even after three rounds of added guidance that reads correctly to him.

That flat line is the warning sign. In Claude Platform's eval hill-climbing loop, mid-run grader drift (a rubric subtly wrong for one feature, or a canonical answer gone stale) does not show up as an implausible jump. It shows up as a feature that won't move no matter what content is added. When one failure bucket resists three rounds of correct-looking content, the next action is re-reading its rubric before writing round four. Should he change the rubric, he must re-grade everything, quantify the shift and decide whether earlier rounds still stand.